The `reason` field in a Claude Code `SessionEnd` hook's input states why the session ended. It arrives in addition to the common input fields, and a matcher can filter on it. The values are `clear` for the `/clear` command, `resume` for a switch through interactive `/resume`, `logout` when the user logged out, `prompt_input_exit` when the user exited while prompt input was visible, and `other` for remaining exit reasons.

```json
{
  "session_id": "abc123",
  "transcript_path": "/Users/.../.claude/projects/.../00893aaf-19fa-41d2-8238-13269b9b3ca0.jsonl",
  "cwd": "/Users/...",
  "hook_event_name": "SessionEnd",
  "reason": "other"
}
```